**The Claude Code Action v0.x-to-v1.0 migration checklist: version, mode, prompt and flags**

The step-by-step checklist in the Claude Code Action migration guide begins by updating the action reference from `anthropics/claude-code-action@beta` to `@v1`. It then says to remove the `mode` input, which is now auto-detected, and to replace both `direct_prompt` and `override_prompt` with `prompt`. Among the inputs that become flags in `claude_args`, which carries Claude Code CLI arguments, are these four:

| v0.x input | v1.0 flag |
| --- | --- |
| `max_turns` | `--max-turns` |
| `model` | `--model` |
| `allowed_tools` | `--allowedTools` |
| `disallowed_tools` | `--disallowedTools` |